**We already have a Cloud KMS key. Can Claude use it, or must I create a fresh one?**

You can reuse it for customer-managed encryption keys (CMEK), provided you add the organization label first. Every Google Cloud KMS key for Claude CMEK must carry the label `anthropic-org-<ORGANIZATION_UUID>` with the value `true`. `<ORGANIZATION_UUID>` is your Anthropic organization ID in lowercase, without the `org_` prefix. Verification fails if the label is missing.

This gcloud command adds the label and keeps any existing ones:

```bash
gcloud kms keys update <your-key-name> \
  --project=<your-project-id> \
  --location=<region> \
  --keyring=<your-keyring-name> \
  --update-labels=anthropic-org-<ORGANIZATION_UUID>=true
```

After labeling the key, go on to grant Anthropic's service account access to it.